A memory store attached to a Claude Managed Agents deployment can be mounted as a read-only filesystem, and the mode that does this is `read_only`. The only other mode is `read_write`, which is the default. To see which of the two applies to a given attachment, a Terraform user reads `resources.memory_store.access` from the `anthropic_beta_deployment` data source, which the Anthropic Terraform provider supplies.